**I set `expectedResource` in the MCP TypeScript SDK, so the audience check is handled for me, right? A teammate says the same about `validate_token_resource` in Python.**

Neither setting checks the token's audience. In the Model Context Protocol (MCP) TypeScript and Python SDKs, you validate the token in your verifier, the code you supply to check access tokens. With `expectedResource` (TypeScript) or `validate_token_resource` (Python) set, the SDK compares the `resource` value that your verifier returns with your server's URL. It only sees what your verifier reported.

A verifier that returns your server's URL as `resource` without inspecting the token would pass that comparison. So check `aud` yourself first: for an introspected opaque token, confirm that `aud` is present and contains the expected audience, usually your server's URL, and only then return `resource`.